**A teammate insists the `ant` worker for self-hosted Managed Agents uses `/workspace` unless told otherwise. My test files appeared in the folder I launched it from, though. Who's right?**

Your test is. `/workspace` is only a value people pass explicitly. The default for `--workdir` on `ant beta:worker poll` is `.`, the current directory. That flag names the directory the agent's tools operate in, and tool calls are sandboxed to it, so set it yourself when the location matters:

```sh
ant beta:worker poll --environment-id env_... --workdir /workspace
```

The other default to know is `--max-idle`, which is `60s`. The command also accepts `--unrestricted-paths` and `--log-format`. Run `ant beta:worker poll --help` for the descriptions of those flags.